GMV Max reports are among the TikTok Ads reports that can be pulled into Claude, according to Markifact's listing in the Claude marketplace. The component that retrieves them is Markifact's TikTok Ads MCP, which also builds campaigns and manages budgets. The plugin that offers this reporting is TikTok Ads by Markifact.